A freelance developer named Tomás has written up an idea for changing the Model Context Protocol (MCP). Someone has agreed to sponsor it, and people are now commenting on it casually. He wants to tell a client where the idea stands without overstating its progress.

The word he needs is Draft. In MCP, major changes are put forward as Specification Enhancement Proposals (SEPs), and a SEP with the status Draft is a proposal that has a sponsor and is undergoing informal review. Both parts match his case: the sponsor is in place, and the feedback is still informal.

Tomás can write, "The SEP is in Draft: it has a sponsor and is being reviewed informally." He should avoid calling it In-Review, because that status describes a SEP that is ready for formal review by the Core Maintainers.